Judging need not be elaborate when testing a fix for preserved thinking, the Claude API check that ties reasoning to an unedited history on models such as Claude Fable 5.2. If known-good outputs exist, diff against them. A brief rubric or an automated checker also qualifies, and the least costly option for the workload wins. A script then replays one configuration and prints how many conversations passed beside the share that broke. Spending for all three arms is signed off together. This arrangement is the minimal eval recipe.